**Q: Do memory and tool result clearing need separate calls or some setup step? I'm using Anthropic's Python SDK.**

No. Both features are switched on in one Claude API request. The memory tool goes in `tools`, the clearing strategy goes in `context_management`, and because context editing is in beta, the call uses `client.beta.messages.create` with the `context-management-2025-06-27` beta:

```python
client = anthropic.Anthropic()

response = client.beta.messages.create(
    model="claude-opus-5-6",
    max_tokens=4096,
    messages=[{"role": "user", "content": "Hello"}],
    tools=[{"type": "memory_20250818", "name": "memory"}],
    betas=["context-management-2025-06-27"],
    context_management={"edits": [{"type": "clear_tool_uses_20250919"}]},
)
```

Here `memory_20250818` is the memory tool's type, and `clear_tool_uses_20250919` is the strategy that clears old tool results. This example runs on Claude Opus 5.6, where the API sends no warning before clearing, so test that Claude saves what it needs in time.